Linked billing has a limit on which credits can be used. The beta feature lets a product built on the Claude API bill a customer's usage to that customer's Claude Platform organization. According to Anthropic's November 17, 2026 announcement, some promotional credits can't pay for the requests that are billed to a customer in this way.